# Where the Google credential lives in a Claude Tag connection

Claude Tag reaches Google Cloud without storing a service account key. It relies on workload identity federation, in which a short-lived identity token is traded at a workload identity pool for a Google credential. The component that makes the trade is Agent Proxy. It exchanges the token and adds the resulting credential to each request at the network boundary, outside the sandbox. Some Cloud Storage requests don't work through the connection.

The token's audience comes from the admin. In the **Connect a Google Cloud identity** dialog, the **Workload identity provider** value is kept exactly as entered and used as the audience. It consists of `//iam.googleapis.com/` plus the full provider name that Google reports:

```text
//iam.googleapis.com/projects/123456789/locations/global/workloadIdentityPools/claude/providers/agents
```

Here `123456789` is a project number, which appears on the project's dashboard in the Google Cloud console. The project ID doesn't belong in that position.

Two settings on the connection concern the calls that Claude makes: the allowed hosts and the **Block requests that mint new credentials** checkbox. The checkbox, on by default, has Agent Proxy turn away calls to Google endpoints it recognizes as producing keys, tokens, or other credentials, even where IAM says yes. It is a best-effort control that may miss some calls that create or read keys, passwords, or tokens, and it is no substitute for least-privilege IAM.

Neither setting reaches the exchange itself. The token exchange, including the step of acting as a service account when one is named, runs inside Agent Proxy, unaffected by the checkbox or by the host list.